**Did Syracuse University pick Anthropic purely because the Claude models were good?**

Model quality was only part of it, according to Jeff Rubin, Syracuse University's Chief Digital Officer. He named the quality of the models first, but said that "perhaps more importantly" the deciding factor was mission alignment with higher education. He pointed to Anthropic's high ethical standard, its safety focus and its values as matching what the university wants to do. Rubin also said that from the beginning Anthropic looked at Syracuse as a partner, not a customer, which mattered to him because the university believes it is on the leading edge of implementing AI and wanted a vendor who would listen and align its offerings with Syracuse's evolving needs.